A report-writing app shows Claude's commentary live, but the screen stays still while Claude composes the document that it passes to a save tool. The developer's loop prints only prose.

In the Anthropic Python SDK, iterating a `client.messages.stream()` stream yields two useful event types. An event whose `type` is `"text"` holds prose in `event.text`. An event whose `type` is `"input_json"` holds a fragment of the tool's input in `event.partial_json`. When the tool definition sets `"eager_input_streaming": True`, those fragments arrive immediately.

```python
with client.messages.stream(
    model="claude-opus-5-6",
    max_tokens=64000,
    tools=tools,
    messages=messages,
) as stream:
    for event in stream:
        if event.type == "text":
            print(event.text, end="", flush=True)
        elif event.type == "input_json":
            print(event.partial_json, end="", flush=True)
    response = stream.get_final_message()
```

Printing both lets users follow the document as it forms. To run the tool, the app reads the assembled `input` of the `tool_use` block in `response.content` and validates it first.